**Running a Claude Agent SDK task with no local transcript**

By default the Claude Agent SDK writes each session, the conversation history of a run, to disk. A task can skip the local transcript, at a price: that session can no longer be resumed. Skipping the transcript also doesn't stop all writes, because certain session files continue to be saved to disk. The setting depends on the language. Python uses the `env` option with the variable `CLAUDE_CODE_SKIP_PROMPT_HISTORY` set to `1`, and TypeScript uses the `persistSession` option set to `false`.